**Q: I set up the corporate-legal plugin a while ago and now one setting is out of date. Is there a quicker way to fix it than going through the whole setup interview again?**

Yes, use the `/corporate-legal:customize` skill. It belongs to the corporate-legal plugin in Anthropic's GitHub repository anthropics/claude-for-legal. It lets you change one thing in your corporate practice profile without re-running the whole cold-start interview (the plugin's first-run setup) and without hand-editing YAML. The skill is meant for requests such as "change my [thing]", "update my profile", "edit my config" or "customize". Its argument is either a section name or a description of what you want changed, as its argument hint shows:

```
argument-hint: "[section name, or describe what you want to change]"
```